# Why the ad-manager skill gates execution

Anthropic's Small Business plugin, published in the GitHub repository `anthropics/knowledge-work-plugins`, includes a skill called ad-manager. Its reference file, `small-business/skills/ad-manager/reference/gotchas.md`, catalogs failure modes that waste a business owner's ad budget. The file says every one of them has a dollar figure attached in the real world, and gives that as the reason the skill gates execution so tightly. Three of its rules concern what an owner is actually agreeing to when an ad change goes live.

The first concerns percentages. "Cut it by 30%" is, in the file's words, "a number the owner cannot feel." An owner can approve it, see the bill later, and find they agreed to something they never pictured. The skill therefore instructs Claude to state the absolute monthly dollars before and after every executed change. The percentage is allowed to remain, but it cannot travel alone.

The second concerns bundling. An owner who says yes to "the plan" has not said yes to five separate money decisions, and the file warns that bundling is how a USD 400 adjustment becomes a USD 2,000 one that nobody remembers agreeing to. Each change gets its own block and its own yes, in priority order. The change that saves money comes first, because it is the easiest to approve and it funds the rest.

The third concerns the words in the ad. Ad copy is a public promise for which the owner is legally responsible, so an invented guarantee or price is a liability rather than a creative flourish. The skill limits copy to what the owner actually offers. When a stronger claim would help, the instruction is to ask the owner whether it is true instead of writing it and hoping.